Players of an interactive fiction app ask whether last week's adventure is still around. The developer had assumed that each story vanished when the player closed the tab, and had begun copying every turn elsewhere.

The app runs on Claude Managed Agents (beta), where sessions are stateful resources and transcripts persist until you delete them. An old story's transcript remains until the app deletes it, so any cleanup is something the developer has to do deliberately.

In data handling terms, Claude Managed Agents is not eligible for zero data retention (ZDR). That status covers the `/v1/agents`, `/v1/sessions` and `/v1/environments` endpoints, and it includes permission policies, the rules that control which tool calls can run. One exception exists: self-hosted Managed Agents under Legacy ZDR.